**`tool_result` blocks after a resumed turn**

A `tool_result` reports the outcome of a client tool call that your application ran. With Resumable Messages (Claude API beta), results are sent once `stop_reason` is `tool_use`. At that point, run the calls from every response of the turn, apart from skipped calls. The last response might hold no `tool_use` block at all. Put one `tool_result` per call that you ran into a new `user` message. Keep `resumption` enabled on that request and leave the token out:

```json
"resumption": {"type": "enabled"}
```